Eligibility for Access Transparency, Claude Platform's audit record of Anthropic personnel viewing an organization's data, is limited: not every customer can have it. An organization finds out whether it qualifies by reading its contract terms or by asking its Anthropic account representative. The feature also has no customer-side off switch. Neither the Claude Console nor the API lets an organization turn Access Transparency off.